No answer appears in the first reply when `claude-opus-5-6` needs data from a tool on the Claude API. In Anthropic's inventory tutorial, the illustrated reply to a stock question prints as:

```text
[thinking] I need the stock and sales for MUG-7 first.
[text] I'll start with the product record.
[tool_use] MUG-7
```

The reply stops at the tool call. Reasoning leads when it is present, though the model can omit it if the next step is obvious. This is how a tool call looks under adaptive thinking, set with `thinking={"type": "adaptive", "display": "summarized"}`.